About 360 credits went to a wrongly framed video when a Nano Banana image edit was chained automatically into Seedance with nothing to stop it. The segment was a mom-selfie hook. Its requester wanted the shot from the phone's own point of view, the mom facing the viewer, but the edit showed her in third person, holding the phone and seen from outside. The QuickDesign skill in anthropics/claude-plugins-community reports this as a real production case and uses it to explain Gate 2, which requires approval of the edited image first.